**From launch to first tool call: how a production session container starts**

On a self-hosted Claude Managed Agents server, a worker is the process that runs a session's tools. Outside of a local experiment, each session gets a container of its own with `ant beta:worker run` inside it, and a launcher such as a spawn script starts that container. The startup can be read as three stages.

First, the credential arrives. The container authenticates with the work item's secret, which takes the place of the environment key. One delivery method is for the launcher to pipe the secret to the container's standard input.

Second, the container saves the secret before the worker starts. The file must be readable by the container's user alone, and `ANTHROPIC_WORK_SECRET_FILE` carries its path. This variable is used at the point where the self-hosted sandbox setup for the hosted service sets `ANTHROPIC_WORK_SECRET`.

Third, two wrapper scripts from the release archive run ahead of the worker. `cma-with-egress` directs the session's tools to the egress gateway when the server runs one, and `cma-with-repositories` clones the session's repositories.

An entrypoint can express the second and third stages. The file path here is only an example, and `...` stands for the worker's arguments:

```bash
umask 077
cat > "$HOME/work-secret"
export ANTHROPIC_WORK_SECRET_FILE="$HOME/work-secret"
exec cma-with-egress cma-with-repositories ant beta:worker run ...
```

The wrappers must already be in the image as executable files. `cma-with-egress` is the archive's `image-build/with-egress.sh` copied to `/usr/local/bin/cma-with-egress`, and `cma-with-repositories` is `image-build/with-repositories.sh` copied to `/usr/local/bin/cma-with-repositories`. An image that runs the archive's `kubernetes/sandbox/worker.sh` doesn't write the prefix itself, since that script already launches the worker behind both wrappers. It still needs both files installed.